**How `stop_reason: "refusal"` replaces `stop_reason: "tool_use"` on the Claude API**

`stop_reason: "tool_use"` accompanies a Claude API response that holds a tool call, expressed as a `tool_use` block. A refusal can arrive after such a block is already complete. The response then reports `stop_reason: "refusal"` in place of `"tool_use"`, while the finished block remains among the blocks in `content`. The call must not be executed, however well formed it looks. In Python, on the parsed JSON body:

```python
may_run_tools = message["stop_reason"] == "tool_use"
```